**Briefing: questions and answers on generating designs with canva-creator**

*What is canva-creator, and where are its pitfalls written down?*
It is a skill in the small-business plugin that Anthropic publishes in the GitHub repository anthropics/knowledge-work-plugins. The reference file gotchas.md lists its common failure modes, with bad and good examples.

*How many API calls does a design take?*
About 5, covering autofill, export and polling, according to gotchas.md. The same file gives Canva's cap as 100 requests per minute per token. A campaign of 10 rows with 4 candidate designs per row produces 40 designs and roughly 200 calls, and the arithmetic worsens when calls run in parallel.

*How fast should designs be generated?*
The recommended rhythm is row by row. The 3 candidates for a row run in parallel, and a 30s pause separates that row from the next. The file's example finishes at about 12 designs a minute, well under the quota.

*What should be settled about photos first?*
The manifest, the inventory of images that the designs need, should be built slot by slot. When a template has more image slots than the brief has photos, the skill tells Claude to say so and offer three choices: reuse the same photo in every slot, have the owner send more photos, or pick a single-image template. Nothing is generated until the owner chooses.

*Is a design ready once the job reports `status: success`?*
No. That status means that Canva accepted the request and produced a design. An empty, stale or wrong-typed `asset_id` still yields `status: success`, with default placeholder graphics in the result. Exporting the design and looking at the rendered output is the only way to tell.